"Apply from a vendor's link" is the set of instructions that a platform sends to a customer who applies to Anthropic for Enterprise Frontier Safeguards (EFS) on Claude Platform. When the customer is ready, the platform also creates an enrollment link for the user profile that covers the customer's internal use. The link is skipped if the customer reports having already linked that profile.